**I always wonder what happens to the time AI supposedly saves. Did anyone at Syracuse University say what they did with the hours Claude freed up?**

One employee did, in an anecdote from Anthropic's case study on Syracuse University. A budget planning officer told Ryan Elstad, Senior Director and Architect for the university's Data and AI team, that work which had previously taken hours now took minutes with Claude. Elstad recounted asking him, "So did you go home early?" The officer's reply, as Elstad reported it, was, "No, I got more work done." In that case the saved time went into additional work. It is one person's account, relayed by Elstad, and the case study does not name the officer.